**I've bundled Python scripts for filling PDF forms in my Agent Skill. How much detail should the workflow give about running them?**

Spell out the exact command at each step that runs a script. A PDF form filling workflow can be written like this:

```markdown
**Step 1: Analyze the form**

Run: `python scripts/analyze_form.py input.pdf`

This extracts form fields and their locations, saving to `fields.json`.

**Step 2: Create field mapping**

Edit `fields.json` to add values for each field.

**Step 3: Validate mapping**

Run: `python scripts/validate_fields.py fields.json`

Fix any validation errors before continuing.

**Step 4: Fill the form**

Run: `python scripts/fill_form.py input.pdf fields.json output.pdf`

**Step 5: Verify output**

Run: `python scripts/verify_output.py output.pdf`

If verification fails, return to Step 2.
```

Four steps name a script with its arguments. Step 2 is an edit to `fields.json`, and Step 3 has Claude fix errors before the form gets filled.